**Tiny test files upload fine, but big documents die partway. Where do I look?**

*Self-hosted Claude Managed Agents, Files API turned on, clients go through a proxy. I never changed the proxy because our other calls worked.*

Start with the proxy. Files API uploads, in preview on self-hosted Claude Managed Agents, can be both large and slow, and any proxy between clients and the server has to be set up to let them through. Working calls on other routes don't show that it is.

For `POST /v1/files`, the proxy has to allow 500 MB bodies and requests that last 50 minutes. It also needs buffering turned off and an idle timeout longer than 10 minutes. Check size and time separately, because a proxy that accepts a large body can still cut off a slow request.